Paging through a draft report on a newly covered company, a supervising editor finds a heading stranded by itself on one page and a lone chart on another. She asks whether the house outline the analysts used permits this.

The analysts worked from the report template in the initiating-coverage skill, part of the equity-research plugin in Anthropic's anthropics/financial-services repository, and its formatting guidance does not permit it. One rule is "MAXIMUM DENSITY": every page should be packed with information, with text, charts and tables interspersed throughout. A second rule is "NO ORPHANED SECTIONS", which the template defines as: "Never have a section header alone or a single chart on its own page." Both of the editor's findings break the second rule. The template's approach is to embed charts within text sections.